**If my token expires halfway through an MCP Inspector session, I have to disconnect and reconnect, right?**

No. An MCP server can refuse a single request mid-session with a `401` or a `403 insufficient_scope`, and the MCP Inspector handles both without dropping the connection.

An expired or revoked token triggers re-authorization. The Inspector parses the `WWW-Authenticate` challenge on the refusal and re-runs the OAuth flow, and the failed request is then retried. A challenge using the `DPoP` scheme (for sender-constrained tokens) is read the same way as a `Bearer` one.

The retry differs by client: the CLI retries the refused request automatically, whereas the web client shows a **Re-authentication required** banner and asks you to retry the action. A refusal for missing scopes takes a separate path called step-up, which re-authorizes for additional scopes.